Reaching a memory store and picking up work call for different credentials in self-hosted Claude Managed Agents (beta). For memory stores, the worker must present the per-session value that can arrive on a work item it claims, called `secret` (`Secret` in C# and Go), which stands in for the environment-wide key. The memory store endpoints turn that key away. Polling the work queue and returning results to sessions are what the environment service key, `ANTHROPIC_ENVIRONMENT_KEY`, authorizes. Workers on cloud platforms use platform credentials instead of that key.